# Checklist: a recurring usage review in Claude Enterprise Analytics

Use this routine when you administer a Claude Enterprise organization and want to link spend to results.

**Explore trends with Analytics chat.** This feature answers plain-language questions about organization usage with a chart and a brief written summary, so you don't have to navigate the dashboard.

- Ask "show me daily spend for the last 30 days" or "who are our top spenders."
- Follow up to refine, drill in or pivot without starting over.
- State a date range when you need one, because 30 days is the default.
- Remember that the data refreshes daily.

**Audit model selection.**

- Compare the models users actually pick with your organization's defaults.
- Where the gap is large, find out whether the model guidance you gave users is getting through.

**Review skills.** A skill stands for a repeatable workflow, such as reviewing a contract.

- Open the Skills view, which reports users, cost per use and total uses for each skill in the organization.
- Filter by group to answer a question like "what skills is my legal team using?", or filter by product surface.
- Export the table as CSV.

**Estimate return per skill.** The arithmetic currently takes place outside the product.

- In your spreadsheet, add a column for value per run, a rough figure such as the employee time one completed task replaces.
- Subtract cost per use from value per run, then multiply by total uses. The result is the net value that skill has generated.